A presentation designer built her firm's slide master and worries that an automated fill will overlook the small spots, such as the thin strip for citations or the corner reserved for a brand mark.

The Content Mapping Reference in the pitch-deck skill of Anthropic's Pitch Agent plugin (repository anthropics/financial-services) covers these spots in its first template analysis step. It has Claude scan each slide for eight kinds of content area: title/header placeholders; subtitle/definition areas; content boxes, which may have label sidebars; table placeholders; chart/visual areas for charts, diagrams or images; metric callout boxes for highlighted key figures; footnote/source bars at the bottom for citations and notes; and a logo placeholder, usually in the top-right corner. Her citation strip and her brand corner correspond to the last two items.